**Q: Price target section in the initiating-coverage skill: what goes in it, and how many words?**

The target length is 300-500 words. Task 5 (Report Assembly) of the initiating-coverage skill, in the equity-research plugin of Anthropic's financial-services repository, lists four things for the Price Target & Recommendation section: the final recommendation, the price target with its upside expressed as a percentage, the key catalysts with timeframes attached, and the key risks to that target. It is the third synthesis section Claude writes in Step 4. The repository's README states that nothing in it is investment advice and that its agents draft analyst work product for review by a qualified professional, so this section is a draft staged for human sign-off.